A teammate reviewing a comic-book appraisal agent asks for a readable dump of its browsing limits, and the developer has been retyping them into chat by hand. The agent object that Claude Managed Agents (beta header `managed-agents-2026-04-01`) returns at creation already holds them. With the Python SDK, loop over `agent.tools`, pick the entry whose `type` is `agent_toolset_20260401`, and turn each item in its `configs` into a dictionary with `to_dict()`:

```python
import json

client = Anthropic()

agent = client.beta.agents.create(
    name="Appraisal Agent",
    model="claude-opus-5-6",
    tools=[
        {
            "type": "agent_toolset_20260401",
            "configs": [
                {"name": "web_search", "allowed_domains": ["auctions.example.com"]},
            ],
        }
    ],
)

for tool in agent.tools:
    if tool.type == "agent_toolset_20260401":
        print(json.dumps([config.to_dict() for config in tool.configs], indent=2))
```

The result is indented JSON of the toolset's config entries, which is where a web tool's settings such as `allowed_domains` live.